**How long does Claude Desktop on 3P keep the token my script prints? Does it call the script on every message?**

The script isn't called for every message. A credential helper, the executable you set in `inferenceCredentialHelper` to print an inference token to stdout, has its output cached by Claude Desktop on 3P. The cache lasts for `inferenceCredentialHelperTtlSec` seconds, and the default is 3600, or one hour. To cache for 30 minutes instead:

```json
{
  "inferenceCredentialHelper": "/opt/corp/bin/corp-cred-helper",
  "inferenceCredentialHelperTtlSec": 1800
}
```

Be careful with very short values: at 120 seconds or less, Claude Desktop stops checking the cached credential's expiry before each turn.